Kofi, an operations analyst, does his best thinking in spreadsheets. After a long conversation with Claude about his retirement, he dreads rebuilding the whole projection by hand just to try a different inflation figure.

He does not have to. Claude Opus 5.5 produces downloadable spreadsheets of the financial model, which can hold adjustable inputs, Monte Carlo results, a Roth conversion schedule, a withdrawal sequence and tax projections year by year. Kofi can open the file in Claude for Excel and keep working there: change an assumption, try a new scenario or extend the projections, all without starting over. He might ask:

```
I want to play with the inflation assumptions. What happens to the withdrawal sequence if we get a 5% inflation year in 2029?
```

Strategies drawn from the model should go to a qualified financial professional before he acts.